Tracking ad spend against a budget goal often means either exporting each channel's daily spend by hand into Google Sheets or paying a third-party tool to extract, transform and load the data, says Anthropic's Austin Lau. His alternative is a live artifact (basically an HTML dashboard) in the desktop app that draws daily spend from Google Ads and Meta Ads automatically and works out pacing. Campaign filters are given in plain English, and connectors let him refresh it whenever he wants. He creates it with Claude Cowork.